Software for classroom microscopes is sold to schools that reach Claude through different cloud platforms, and its developer wants a single code path for sending slide captures. Base64 is the answer, since it is the only image source type available on every platform that supports Claude vision. URL and Files API sources are missing from Amazon Bedrock and Claude Models on Google Cloud (Google managed).

A base64 source embeds the encoded picture in the request body. In Python, with `image1_data` holding the base64 string of a PNG:

```python
image_block = {
    "type": "image",
    "source": {
        "type": "base64",
        "media_type": "image/png",
        "data": image1_data,
    },
}
```

The block belongs in the `content` list of a `user` message. One limit deserves a check before sending: Amazon Bedrock caps each image at 5 MB, measured in base64-encoded form.